`data-consolidate`, a skill in Anthropic's Claude for Manufacturing plugin, is suspicious of operation actuals that match too closely. When two work orders agree to the hundredth of an hour per piece, the skill says "that is the backflush check, not a good week." It tells Claude to flag the case `probable_standard` and to show why. The skill's data quality report lists each `probable_standard` row together with the arithmetic that set the flag.